The monthly spend cap is the most an organization can spend on the Claude API in one calendar month. Three usage tiers, the levels that define an organization's limits, carry such a cap. On the Start tier it is $500 USD, on the Build tier it is $1,000 USD, and on the Scale tier it is $200,000 USD.